**Worked example: one member listing in Java, C# and TypeScript**

A team runs services in three languages, and each needs the complete member list from the Claude Admin API, the API that manages an Anthropic organization. Results arrive in pages, so each version uses its SDK's auto-paging form, which fetches later pages during iteration. The Admin API is in SDK releases from August 26, 2026 on.

**Java.** Accessors are method calls, and parameters are made with builders found in `com.anthropic.models.beta.organization.*`. Calling `.autoPager()` on the list result gives something a `for` loop can traverse.

```java
var params = UserListParams.builder().limit(10).build();
for (var user : client.beta().organization().users().list(params).autoPager()) { /* ... */ }
```

**C#.** Names are capitalized, and the listing call is:

```csharp
client.Beta.Organization.Users.List(new() { Limit = 10 })
```

With the resulting page stored in a variable called `page`, the `Paginate()` method carries the loop across all pages:

```csharp
await foreach (var u in page.Paginate()) { /* ... */ }
```

**TypeScript.** No separate pager method is needed, because `for await` over the list call does the paging.

```typescript
for await (const user of client.beta.organization.users.list({ limit: 10 })) { /* ... */ }
```

When the TypeScript service later reaches for other resources under `client.beta.organization`, multi-word names appear in camelCase: `serviceAccounts`, `externalKeys`, `apiKeys` and `rateLimits`.